Before each campaign, Oskar, an account manager at an advertising agency, copies material out of the tools his team uses and pastes it into Claude piece by piece. It is slow, and he would prefer that Claude reach those tools itself, provided he still decides what it can touch.

Connectors are the answer. A connector lets Claude use one of his tools, and Claude is more powerful when it works directly with a person's systems.

The setup is one connector per tool: Oskar adds a connector for each tool he wants Claude to use. Permissions and access stay under his control. In a campaign-brief workflow in Claude Cowork, connecting tools is one of the setup steps, alongside trying the optional Marketing plugin and setting a working folder for the campaign's files.